A certificate authority (CA) that you made for a Claude Enterprise MCP tunnel has to reach two places: the tunnel and the setup component on Kubernetes. Work with an Owner to add it to the tunnel. For the setup component, swap the whole `certificates` block of `values.yaml` for one with `caSecret`, then load both CA files into the Secret it names. In the "Your own CA" option, that Secret is `tunnel-ca`.

```yaml
certificates:
  caSecret: tunnel-ca
```

```bash
# Run where ca.crt and ca.key are
kubectl -n mcp-tunnel create secret generic tunnel-ca \
  --from-file=ca.crt --from-file=ca.key
```